**Q: Which models take the effort parameter on the Claude API? Is the list shorter for Managed Agents?**

The list is identical. On the Claude API, effort (the control over how many tokens Claude spends on a response) is available in both the Messages API and Managed Agents for these models:

- **Fable:** Claude Fable 5.2, 5.1 and 5
- **Mythos:** Claude Mythos 5.2, 5.1 and 5, plus Claude Mythos Preview
- **Opus:** Claude Opus 5.6, 5.5, 5, 4.8, 4.7, 4.6 and 4.5
- **Sonnet:** Claude Sonnet 5.6, 5.5, 5 and 4.6
- **Haiku:** Claude Haiku 5.5

This applies to the Claude API itself. Other platforms, such as Amazon Bedrock and Claude Platform on AWS, have their own model lists.